The Running Token Reconciliation and Running Fiat Reconciliation tabs of the TRES Finance Ledger Reconciliation report test whether flows balance. On the token tab, a non-zero Check (T) means that Opening + Inflows - Outflows - Fees does not equal Closing for that asset. The fiat tab applies the same test in fiat, where a non-zero Check ($) shows that the fiat flow does not balance. The tres-report-analyzer playbook for Claude Code has Claude report passing versus failing counts for both, plus the total fiat gap on the fiat tab.